**Q: I need Claude Code to send requests to a custom API endpoint. Do I edit `.credentials.json` for that?**

Leave that file alone. Claude Code manages `.credentials.json` itself through the `/login` and `/logout` commands, and it isn't the place to change where requests go.

To route Claude Code's requests through a custom API endpoint, set the `ANTHROPIC_BASE_URL` environment variable instead. Substitute your own endpoint for the placeholder URL here:

```bash
export ANTHROPIC_BASE_URL="https://your-endpoint.example.com"
claude
```

In short, `/login` and `/logout` handle the stored credential, and `ANTHROPIC_BASE_URL` handles the destination of the requests.